**Skills (Claude)**

Skills are Anthropic's way of teaching Claude repeatable workflows tailored to how a particular person works. Anthropic introduced the feature in October and followed up on December 18, 2025 with an update aimed at organizations and partners. That later update added central management for admins, a directory of skills built by partners, and the Agent Skills open standard.